To see what the adapter complained about while loading a run directory, a developer using Claude Platform's hillclimb eval reporting needs the `--check` option and should watch stderr. Opening `state.json` or `report.html` will not help, since those diagnostics may include filesystem error messages and absolute paths and are stripped by `build-report.mjs` ahead of writing. They exist only in what `load()` returns in memory, under the top-level names `warnings` (`string[]`), `errors` (`string[]`) and `trace_stats` (`object[]`).